Several thousand students were to take part in a planned randomized controlled trial of an AI-powered system that supports teachers, according to Anthropic's customer story on the education nonprofit Pratham. The story presented Anthropic's coming support for this system as part of a partnership with Pratham that was already growing. The Pratham initiative in question is called Tech in TaRL, where TaRL is short for Teaching at the Right Level.